**`GET /v1/messages/batches/{message_batch_id}` (Claude API)**

`GET /v1/messages/batches/{message_batch_id}` is the Claude API endpoint titled Retrieve a Message Batch, where a Message Batch is a batch of Message creation requests. The endpoint is idempotent and can be used to poll for the batch's completion. To access the results of the batch, the caller makes a request to the `results_url` field in the response.

```
GET /v1/messages/batches/{message_batch_id}
```